**Q: Card declines spike right after a deploy. Looking at the deploy first is what the On-Call Kit's web-shop example recommends, isn't it?**

It teaches the opposite order. In the fictional web-shop example in Anthropic's oncall-kit repository, one replayed incident failed validation because a decline spike was blamed on a deploy that was only coincidental. The proposed fix to `card-declines.md`, the reference file for that failure class, read: "check the upstream processor's status feed *before* correlating with deploys". The change was applied. So the payment processor's status feed comes first, because a deploy that merely happened near the spike can be wrongly blamed for it.